**Access revocation and in-progress Claude Managed Agents work**

Revoking Google Cloud access has a limited effect on Claude Managed Agents under Claude Models on Google Cloud (Anthropic managed), the Claude API run by Anthropic and reached through a Google Cloud project. Access is checked at one moment only: when a session or a deployment is created. A session that is already running carries on after its creator loses access, and a scheduled deployment (beta) starts each run without re-checking the identity that made it. Anyone who removes a user or rotates a service account should review the sessions and deployments that identity created.